A Slack channel that has not been set up does not become set up by having a Claude Tag Bundle attached to it. The order is fixed: the channel, or the workspace in the case of a workspace target, must be set up first, and the attachment follows. This requirement belongs to Attach Bundle, the beta Claude API endpoint for attaching Bundles to Slack channels and workspaces.